**Access limits in Claude Code 2.1.341 and 2.1.345**

Claude Code limits what Claude can reach in several ways, and version 2.1.341 tightened four of them.

*Saved logins.* Sandboxed commands stopped reading saved SSH, cloud and similar logins by default. One login can be allowed with `sandbox.filesystem.allowRead`. All of them are allowed when the preset is `"none"`:

```json
{ "sandbox": { "credentials": { "preset": "none" } } }
```

In Claude Desktop the hiding was paused, except with telemetry off or on third-party providers where Claude Code's own settings turn on the sandbox. Desktop admins keep access by setting the same preset in managed settings, with a warning: without `parentSettingsBehavior: "merge"`, any setting there turns the sandbox off.

*Folder trust.* Demo mode (`IS_DEMO`) and background sessions began asking whether a folder is trusted; setting `projects["<path>"].hasTrustDialogAccepted` to `true` in `~/.claude.json` skips the question, with `/` used in Windows paths. Claude also asks before it uses an untrusted worktree of another repository, such as a submodule. VS Code chats start only in trusted folders, and the rule includes the home folder.

*Running programs.* Auto mode tells Claude to stop only programs that it started, unless the user asks it to stop another.

*Connectors.* In claude.ai connectors that an organization limits, a tool with no setting of its own asks before every use.

Version 2.1.345 then widened what Claude can see in VS Code. New tools show it the user's recent terminal commands with their output and list the open tabs. Permission rules can make each tool ask first or turn it off.